**Q: Every new hire sets up the same SSH connections by hand in Claude Desktop. Can we hand them out centrally, and will people be able to break them?**

Use the `sshConfigs` key in your organization's managed settings. It pre-configures SSH connections that appear in Claude Desktop's environment selector, the control where users choose where Claude Code runs. An SSH session runs Claude Code on a remote machine with the desktop app as the interface. Users can't delete these managed connections, and the only thing they can edit is their own **Worktree folder**. Desktop itself reads `sshConfigs` on the local machine, the computer where the app runs.